**I assumed any Enterprise Admin API key could do everything in the Claude Tag API. Why am I getting a 403 about scope?**

The kind of key is only one requirement, because the key also needs the scope that the endpoint requires. The Claude Tag API (beta, Claude Enterprise organizations only) needs `read:claude_tag` for a read and `write:claude_tag` for a change. A key without the required scope gets the `403` error `api_key_scope_missing`:

```text
the API key lacks the scope this request needs: `read:claude_tag` for a read, `write:claude_tag` for a change
```

Work out whether the failed request reads or changes something, and then resend it with a key that has the matching Claude Tag scope.